`$block->text` is the property that the Anthropic PHP SDK quickstart echoes to print Claude's answer. It is read only after `$block instanceof TextBlock` succeeds, inside a `foreach` over `$message->content`, the content blocks of the response. Each piece of text is followed by `PHP_EOL`. The script's header loads Composer's autoloader and imports three classes: `Client`, `Model` and `TextBlock`.

```php
<?php
require 'vendor/autoload.php';

use Anthropic\Client;
use Anthropic\Messages\Model;
use Anthropic\Messages\TextBlock;

// ... $message = $client->messages->create(...);

foreach ($message->content as $block) {
    if ($block instanceof TextBlock) {
        echo $block->text . PHP_EOL;
    }
}
```